**Q: Clinical-trial-protocol-skill: how many modes, and what's the difference?**

Two. Anthropic's clinical-trial-protocol-skill, which generates clinical trial protocols for medical devices or drugs, offers Research Only Mode and Full Protocol Mode. Research Only Mode covers Steps 0-1: it collects information about the device or drug, researches similar trials, FDA guidance and published protocols, and ends with a research summary. Full Protocol Mode covers Steps 0-5. It opens with those same two steps, then writes the protocol's sections and produces a final file for stakeholder review. Both modes start from an intervention idea, and the user picks one from the main menu after invoking the skill.